A private equity analyst who needs to evaluate a target's revenue quality, build a cohort analysis or assess customer economics can use phrases such as "ARR analysis", "LTV CAC", "net retention", "revenue quality", "cohort analysis", "customer economics" or "unit economics". These are the triggers for a skill that examines annual recurring revenue (ARR) cohorts, LTV/CAC (lifetime value to customer acquisition cost), net retention, payback periods, revenue quality and margin waterfall. That skill is `unit-economics`, in the private-equity plugin of anthropics/financial-services, Anthropic's GitHub repository, where it is described as essential for subscription, recurring revenue and software/SaaS businesses.